List Workspaces For Service Account, a beta endpoint of the Claude API, can be called with curl. The command below lists the workspaces of the service account whose ID is stored in `$SERVICE_ACCOUNT_ID`:

```bash
curl https://api.anthropic.com/v1/organizations/service_accounts/$SERVICE_ACCOUNT_ID/workspaces \
    -H 'anthropic-version: 2026-10-21' \
    -H "Authorization: Bearer $ANTHROPIC_API_KEY"
```

Despite the variable name `$ANTHROPIC_API_KEY`, the bearer value must be an OAuth access token with the `org:admin` scope, because Admin API keys are not accepted.